Claude Fable 5.2's prompt caching minimum is 512 tokens, compared with 1,024 tokens on Claude Opus 4.8. The minimum is the shortest prompt length that can be cached. Prompts from 512 tokens up to just under 1,024, which Claude Opus 4.8 couldn't cache, can create cache entries on Claude Fable 5.2, and no code changes are required for that to happen. The migration checklist accordingly asks you to review prompts whose length is near the minimum.